**Adjusting effort partway through a chat on Google Cloud or the Claude API**

A long conversation may reach a harder stretch where a different effort setting makes sense, and the cached prompt should survive the change. Insert a message with `role: "system"` into `messages` and give it `output_config.effort`; turns after it use that effort. Claude Opus 5, Claude Mythos 5.1, and Claude Fable 5.1 got this in beta on the Claude API on September 1, 2026, and on Google Cloud on September 3, 2026. The feature is per-message effort, and requests include the `mid-conversation-output-config-2026-07-01` beta header.